**"Invalid signature in response from identity provider"**

This Claude for Government sign-in error concerns SAML single sign-on and has three possible causes. The identity provider doesn't sign the assertion, which is required once the SAML section is saved. The provider's signing certificate has expired. Or the certificate isn't the one in the saved metadata. For an unsigned assertion, set the provider to sign it; nothing needs to change in Claude for Government. Otherwise, renew the certificate if it expired, then paste the new metadata under **Connect with SAML**.